A materials planner has been asked where every piece of a rejected lot is sitting right now. Some are on shelves, some may still be on the press, and some left on trucks last week.

For a nonconformance report (NCR), the `ncr-writeup` skill in Anthropic's Claude for Manufacturing plugin sets an order for the search. It tells Claude to read the plant's consolidated workbook first. On-hand quantity comes from the `inventory` tab, which has one row per part per location, and parts still at the machine come from `production_output`. Each location is mapped into the five containment types using the plant's vocabulary from the `## Plant context` block. In-transit and at-customer quantities are not on `inventory`, so Claude then reads shipment records, using the ERP (Oracle NetSuite or Infor M3) when it is connected.